**If we're stuck with the lite report, how does anyone, the analyzer included, inspect the charts and pages from a case?**

By opening the files themselves. The lite report for a `/claude-api hillclimb` eval renders no input attachments, no output attachments and no fenced `html`, `svg` or `json` blocks. What it provides is a link to each trace file, the JSON record of one case's conversation. You and the analyzer, which reads transcripts between rounds to propose changes, both follow each attachment's `ref` and open that file directly from its path. For this to work, the runner still has to save the artifacts and keep every `ref` relative to the flow root, just as it would for the full viewer.